**The Models API shows compaction as a capability for my Claude model. That means the kept turns' thinking is safe, doesn't it?**

No, that field answers a narrower question. `capabilities.compaction`, which you read from the Models API with the beta header, reports on-demand compaction itself (beta `compact-2026-09-04`). It does not report the append-only form under preserved thinking, in which `thinking` blocks in the turns kept after compaction stay valid. That form's models and platforms are named under Availability at `https://platform.claude.com/docs/en/build-with-claude/compaction-thinking-blocks`. Check there for your exact model and platform, since support differs by platform. A model that is not listed on your platform should be treated as not having the form, whatever the capability field says.